A Claude Science plugin may use a site that needs an API key you never saved in Claude. You don't have to set the key up in advance: when Claude needs the missing key, you can add it from a card beneath Claude's reply. For Team and Enterprise members, an Owner must first enable **API keys for plugins** in **Organization settings > Capabilities** and allow the site there if it is pending.